Among the causes on the Google Cloud side, one accounts for failed Workload Identity Federation exchanges with the Claude API more often than any other: the identity token arrives without its `email` claim, which holds the service account address. The remedy lies in how the workload asks the metadata server for the token. Adding the query parameter `format=full` to the request makes the returned token include the claim.

```bash
curl -sS -H "Metadata-Flavor: Google" \
  "http://metadata.google.internal/computeMetadata/v1/instance/service-accounts/default/identity?audience=https://api.anthropic.com&format=full"
```